Monthly re-forecasts follow the close of actuals, and a weekly check catches that close. This request has Claude run your custom /forecast-scenarios skill, which rebases the model and refreshes all three scenarios:

```
Set up a scheduled task for every Monday at 9am: if new actuals have closed, run /forecast-scenarios against them, write the updated model and scenarios to Planning / FY-forecast, and save the assumptions memo alongside.
```

Local folders are reachable only while your machine is on and awake and the Claude desktop app is open. Besides asking Claude, you can create the scheduled task from Scheduled in the sidebar.